Once a week, by default, users of the Legal Builder Hub plugin can learn about community legal skills that were added or updated without running a search themselves. A scheduled agent checks the skill registries the hub watches and posts notifications, following whatever update preferences the user has set. That agent is named registry-sync, and it ships with the Legal Builder Hub in Anthropic's claude-for-legal repository on GitHub.